Hannah has just taken over marketing at a pet supply store. Her predecessor left behind popups, past email campaigns and some saved subscriber groups in Poptin, and she needs to learn how they have performed and what fields the contacts carry.

The Poptin plugin for Claude includes a skill named `analyze-poptin-performance` for this kind of review. Using the connected Poptin account, it reviews popup and email campaign performance, inspects saved segments (the stored audience groups), and lists contact-property definitions, which describe the properties set up for contacts.

With the store's Poptin account connected, Hannah can ask Claude how the existing popups and campaigns have performed, what the saved segments are, and which contact properties are defined. Creating or updating segments is a different job, handled by the plugin's `manage-poptin-audiences` skill.